Popular editors like VS Code and Neovim use a language server for Elixir, and Claude Code can draw on that very same server. The shared server is ElixirLS. Claude Code reaches it through a plugin from the Claude marketplace named Elixir LS (`elixir-ls-lsp`), which integrates the server to supply code intelligence and diagnostics for Elixir projects.